A youth-league statistics site answers coaches' questions by dropping the entire match-results file into the prompt as text. Requests are expensive, and the averages that come back often fail a spot check.

On Claude Platform, data files are better handled through code execution: Claude works on the file by running code, and the contents need not be sent as prompt text. Anthropic tested this on a data task of 25 questions. The score rose from 7 correct to 25 of 25, the work ran faster, and cost fell by 92%.

One condition attaches to that 92%: it was measured with prompt caching off. A site that already caches its prompts should measure its own saving, using a few coaches' questions with known answers and recording cost per task beside the score.